# True or false: interpreting a remote session transcript

Each statement concerns `GET /v1/compliance/apps/sessions/remote/{session_id}/messages`, the Compliance API endpoint that gives Claude Enterprise organizations the transcript of a remote session.

**1. Claude's thinking appears between the prompt and the reply.**
False. The transcript has user prompts, assistant responses, tool calls and tool results. Thinking blocks are left out, and so are images.

**2. A `user` role means a human typed the message.**
False. Some `user` messages do not come from a person. The transcript also lacks some of the messages that Claude received.

**3. Assistant messages have `sent_by_user_id` set to `null`.**
True, always. The field names a sender only for user messages in agent-owned sessions, and only when the sender is attributable.

**4. Sorting by `created_at` is a safe way to rebuild the conversation.**
False. The values are commit timestamps. Two messages in a row can share one, or the later message can carry a slightly earlier time. Keep the sequence that the API returned.

**5. A tool result showing just a path and a brief preview may have more text further down.**
True. In some organizations a connector's result can be saved to a file. The `tool_result` then ends with one or more entries, each starting with the line `[Text from file <path>]` and continuing with saved text.

**6. Those saved-text entries are always present.**
False. They can be missing, for instance when the result was too long to show in the conversation.